The definition below configures `web_search_20260209`, a version of Claude's web search tool, for direct calls only:

```json
{
  "type": "web_search_20260209",
  "name": "web_search",
  "allowed_callers": ["direct"]
}
```

With it, Claude invokes the tool itself and the internal code execution step is bypassed. On models that don't support programmatic tool calling, the `_20260209` web tool versions require this setting. Omitting it there makes the Claude API return a validation error telling the developer to set it.